`content_block_delta` events carry incremental updates to content blocks in a Claude Messages API stream, but three kinds of block arrive whole without them:

- `redacted_thinking` blocks, unless the request asks for token estimates
- server tool results, such as `web_search_tool_result`
- the `fallback` block at each model boundary of a server-side fallback

Such a block still has its `content_block_start` and `content_block_stop` events.